A coordinator in Claude Managed Agents (beta) lists its specialist subagents by agent ID, so each specialist must already exist when the coordinator is defined. That fixes the order of calls: specialists first, coordinator second. Specialists are regular agents, and in the Python SDK both kinds come from the same method, `client.beta.agents.create`.

```python
toolset = [{"type": "agent_toolset_20260401",
            "default_config": {"enabled": True, "permission_policy": {"type": "auto"}},
            "configs": [{"name": n, "enabled": False} for n in ("web_fetch", "web_search")]}]

test_writer = client.beta.agents.create(
    name="Test writer", description="Writes and runs tests.",
    model="claude-sonnet-5-6", system="Write focused tests and run them.", tools=toolset,
)
lead = client.beta.agents.create(
    name="Engineering lead", description="Plans and makes code changes.",
    model="claude-opus-5-6", system="Make the change, then delegate tests to Test writer.", tools=toolset,
    multiagent={"type": "multiagent_20261001",
                "subagents": {"type": "enabled", "predefined_agents": [test_writer.id],
                              "inline_agents": {"type": "disabled"}}},
)
```